A platform team at a streaming-media company spins up and retires test environments every week. They want a script to handle the tunnel side of that lifecycle: make one, see what exists, and put old ones away.

MCP tunnels on Claude Platform (research preview) have a REST interface for this, the Tunnels API, located at `/v1/tunnels`. It supports:

- creating, listing and archiving tunnels,
- registering CA certificates,
- revealing or rotating the tunnel token.

The script can create a tunnel for a new environment, register its CA certificate with `POST /v1/tunnels/{tunnel_id}/certificates`, reveal the token, and archive the tunnel when the environment is retired. Each call needs an access token with the `workspace:manage_tunnels` scope from Workload Identity Federation in the `Authorization` header, plus `anthropic-version: 2026-10-21` and `anthropic-beta: mcp-tunnels-2026-06-22`.